`AllowedRoots` in Go, `allowedRoots` in TypeScript and `allowed_roots` in Python matter when a self-hosted Claude Managed Agents (beta) agent should save final deliverables outside its working directory. Adding the directory to that option lets the worker's file tools write to it, and this route is open only to SDK workers. A directory inside the working directory, such as `/workspace/outputs` when the working directory is `/workspace`, needs no such entry. Either way, state the directory's full path in the agent's system prompt.